Third-party marketplaces are where many popular Claude Code plugins are published. A marketplace is a catalog of plugins that a repository defines, and a third-party one belongs to the plugin's own author. Because many well-known plugins appear in no Anthropic marketplace, including the official `claude-plugins-official` one, a user who wants such a plugin goes to its author's marketplace. Anthropic doesn't review these author-run catalogs, so read the Claude Code "Plugin security and trust" guidance before adding one.